Someone configuring @Claude agents has several kinds of setting to understand: agents and agent scopes, identity profiles, presets, connections, rules, GitHub repositories and custom instructions, along with the inheritance model and the best practices for configuration. One reference guide covers all of these topics. It is the skill named `config-guide`, shipped in the claude-tag-troubleshoot plugin of the anthropics/claude-tag-plugins repository on GitHub.